Every file in the bucket could end up within reach of code from a single session if a self-hosted Claude Managed Agents deployment on Docker Compose is set up the wrong way. The weak point is an identity that session code is able to take for itself. For the preview Files API on Docker Compose, that identity is the host's cloud role, which is why the server should be passed a credential for the bucket rather than depend on that role.